To limit where people in an organization get Claude Code plugins, an administrator lists the approved marketplace sources in managed settings. Claude Code then checks that list at five points: when a marketplace is added, and when a plugin is installed, updated, refreshed, or auto-updated. The setting that holds the list is `strictKnownMarketplaces`. It takes an array in which each element is a marketplace source object, and managed settings are the only scope that it can be placed in.